Two services at a bookkeeping firm query the same uploaded instruction folders on the Claude API and get JSON with different field names. The older service shows `display_title`, and the newer one shows `display_name`.

Both are calling the Skills API, and the difference is the `anthropic-beta: skills-2025-10-02` header. The Skills API is out of beta and requires no beta header, so the newer service omits it and receives the current response shapes. The older service still sends it, keeps working, and keeps receiving the beta shapes.

Nothing is broken, and migration is optional: the existing integration goes on functioning until someone changes it. When the firm does drop the header from the older service, those requests switch to the current shapes, so its parsing code has to be updated in the same change.